**Mock interview: back-end identity for Linked billing**

*Interviewer:* Your product adopts Linked billing, the Claude Platform beta where customers pay for Claude usage from their own organization. Client authentication is saved on the OAuth app. Can the back end call the Claude API now?

*Candidate:* Not on that basis. Client authentication only shows `auth.claude.com` that a request is from our app. The back end calls the Claude API as a service account, a non-human account in our organization, and that account authenticates with a separate federation rule.

*Interviewer:* Will any service account do?

*Candidate:* For billing linked customers, only the one saved under **Operator service account** on the **Client authentication** tab. It also can't be the operator of another app already.

*Interviewer:* How would you scope its rule?

*Candidate:* I'd keep the default, `workspace:developer`. Creating user profiles, checking whether a customer is linked and unlinking all depend on it. I wouldn't add `org:admin`, since that spans the whole Admin API.

*Interviewer:* And the rule's audience?

*Candidate:* Left blank, it usually differs from the **Expected audience** that the app displays. In that case we need two JWTs.

*Interviewer:* Months later, with customers linked, someone wants to rename things by creating a fresh service account. What do you tell them?

*Candidate:* That both halves of the plan carry risk. Selecting the new account as operator stops customers' OAuth tokens from billing. Archiving the account while it is the operator is worse, because all billing as our app stops.